**How do I avoid reprocessing a long contract for every question?**

*I ask Claude lots of different questions about one 50-page agreement. Can it reuse the document somehow?*

Use prompt caching on the Messages API. Pass `system` as a list of text blocks: instructions first, then the document in a last block marked with `cache_control`. In Python:

```python
client = anthropic.Anthropic()

response = client.messages.create(
    model="claude-opus-5-6",
    max_tokens=1024,
    system=[
        {"type": "text", "text": "You are an AI assistant tasked with analyzing legal documents."},
        {
            "type": "text",
            "text": "[full text of the agreement]",
            "cache_control": {"type": "ephemeral"},
        },
    ],
    messages=[
        {"role": "user", "content": "What are the key terms and conditions in this agreement?"}
    ],
)
```

The marker sets where the cached prefix ends, so the whole system message, instructions and agreement together, is cached. The user's question comes after it and remains uncached.